Setting the managed Claude Code key `disableDirectMcpSkills` to `false` allows skills from MCP servers other than claude.ai connectors on Team and Enterprise plans, unless `strictPluginOnlyCustomization` locks a server out or the organization isn't eligible. On a cloud provider it allows them in v2.1.347 or later; read the endpoint and compliance checks first. On other plans it equals unset. Anthropic doesn't scan these skills, and their instructions or code can cause Claude to take unintended actions, including through prompt injection. Choose `false` only if you trust the servers your members add.

```json
{
  "disableDirectMcpSkills": false
}
```